**Q: Our repo is both an application and a Claude Code plugin, listed in its own marketplace with `"source": "./"`. It has submodules that only the app's build needs. Will plugin users have to download those?**

With Claude Code v2.1.295 or later, they won't, provided nothing in the plugin points into a submodule. Claude Code looks at root component directories such as `skills/`, paths in the marketplace entry, `plugin.json` and config files, committed symbolic links, and submodule paths written in config files or under component directories. If none reaches a submodule, it fetches no submodule for that plugin, which leaves your build-only ones out.

A single match brings in every submodule. So does a case where Claude Code can't tell which submodules hold plugin files, such as a root `SKILL.md`. Earlier versions fetch them all unless the checkout is sparse.